**Q: Can a Rust crate be listed directly in the MCP Registry? I assumed Rust wasn't covered.**

Rust is covered through the Cargo package type. In the `server.json` that describes your Model Context Protocol (MCP) server, give the package entry `"registryType": "cargo"`:

```json
{
  "$schema": "https://static.modelcontextprotocol.io/schemas/2025-12-11/server.schema.json",
  "name": "io.github.username/widget-mcp",
  "title": "Widget",
  "description": "Rust-native MCP server",
  "version": "0.3.0",
  "packages": [
    {
      "registryType": "cargo",
      "identifier": "widget-mcp",
      "version": "0.3.0",
      "transport": {
        "type": "stdio"
      }
    }
  ]
}
```

One limit applies to where the crate lives. For Cargo packages, the MCP Registry, which is in preview, currently supports only the official crates.io registry at `https://crates.io`.